**The code grader's two criteria**

The code grader is the part of a Claude prompt evaluation that scores output with program code. It evaluates two main criteria. The first is format compliance: the output should contain only the requested format, whether Python, JSON, or regex, with no explanations attached. The second is valid syntax: the output must be something that can actually be parsed or compiled successfully.